**Adding one key to a policy that already exists**

A university IT team has controlled Claude Code on its lab Macs for months through `/Library/Application Support/ClaudeCode/managed-settings.json`. Now Aisha, a new technician, must add an environment variable for Claude Desktop on third-party (3P). The sample she found includes the line `"parentSettingsBehavior": "merge"`, which the lab's file lacks, and she is tempted to paste it in.

She should leave that line out. The lab's file holds Claude Code managed settings, the administrator policy for Claude Code, and the Macs had them before this change. In that case the administrator adds the new key to the existing settings and leaves `parentSettingsBehavior` as it is, whether set or unset. Changing it changes how the Claude Code policy and the Claude Desktop policy combine. Setting it to `"merge"` is the step for a machine's first managed settings only.